**The Sentry `sessions` endpoint**

`GET /api/0/organizations/{org}/sessions/` reports release health in Sentry, including the crash-free rate. Its `field` parameter selects the measure, with `sum(session)` and `crash_free_rate(session)` as examples, and it also accepts `groupBy`, `interval` and `statsPeriod`. The API reference of the sentry-api skill in Anthropic's claude-tag-plugins repository lists it with the release and deploy endpoints, although its path sits directly under the organization.

```
GET /api/0/organizations/{org}/sessions/?field=sum(session)&statsPeriod=14d
```